For Claude to draw charts, diagrams, and question forms in Claude for Government, a setting that shipped turned off had to be enabled, and members needed a Claude Desktop version newer than 18.57950. From Claude Desktop 19.28495.0, release 2026.12.16.1 brought charts drawn in Code on macOS and Linux under the same control. The control, introduced in release 2026.12.09.1 under **Config > Product availability**, was **Inline visualizations**.